"Built-in safeguards," as Bradley Axen of Block used the term in his October 8, 2026 interview with Anthropic, means two things: the way Claude Fable and other frontier models are tuned not to take part in dangerous activities, and Anthropic's own safety classifiers. Axen, Block's Head of AI Capabilities, called these safeguards really critical for the day-to-day actions Block lets models take, such as opening pull requests, reviewing code and querying logging systems and analytical databases.